Runlayer, a Claude-powered AI security and enablement platform in the Claude Marketplace, describes the problem it addresses in two parts. Employees, its listing says, are running agents and connecting MCPs (Model Context Protocol integrations) faster than security teams can see them. At the same time, AI leaders have to drive adoption and prove return on investment (ROI) without a playbook. Runlayer says it answers both by giving every employee the "golden path" to build agents and delegate real work, with security and control built in.